**Q: Customer feedback is scattered everywhere and I never get around to answering reviews. Can Claude help?**

The `review-reputation` skill in the Claude Small Business plugin handles this. It gathers your reviews and customer feedback into themes, drafts replies to reviews, and spots customers who've gone quiet. Its default sources are Gmail, HubSpot, Monday.com, PayPal, Shopify, Square, Stripe, Zoho CRM and Zoho Desk, and you can swap in your own tools when you customize the plugin. The replies are drafts, so none of them posts until you approve. The plugin requires a Pro, Max, Ultra, Team or Enterprise plan.